**Q: I avoid the mouse as much as I can. When I'm typing in Claude Docs, how do I get out of the text, jump up to the title, or reach the formatting buttons?**

Three sets of keys cover this, and they're listed as working anywhere in a doc. Escape takes you out of the text, on Mac and Windows alike. Tab or Shift+Tab carries you between the title and the body, though on a list line those two keys indent and outdent, and in a table they change cells. For the formatting toolbar, or for the actions belonging to the block your cursor is in, press F6, Cmd+F6, or Option+F10 on a Mac. The Windows equivalents are F6, Ctrl+F6, or Alt+F10.